**Advisor, compaction and fallback tokens in Claude API usage**

*My agent uses the advisor tool and compaction. Is the reasoning from those calls rolled into `thinking_tokens`?*

It isn't. Two counts in a Claude API response, `usage.output_tokens` and `usage.output_tokens_details.thinking_tokens`, exclude other model calls made along the way. Three kinds are left out:

- compaction summaries
- advisor calls
- attempts made before a server-side fallback

Look for these in `usage.iterations`, where they appear as entries. If your accounting stops at the two counts above, it misses those calls, so read `usage.iterations` as well.

Expect one gap in the data: entries in `usage.iterations` have no thinking count of their own, so they won't tell you how much of an advisor call or a pre-fallback attempt went to thinking.